**Q: What kinds of jobs call for several prompts in a row, and what would that look like?**

The technique is prompt chaining: separate sequential prompts, each passing its output to the next. Anthropic's article "Best practices for prompt engineering for 2026" (November 10, 2025) recommends it when a complex request needs breaking into steps, when you need iterative refinement, when you're doing multi-stage analysis, when intermediate validation adds value, or when a single prompt produces inconsistent results.

Its example is a three-step research summary:

1. "Summarize this medical paper covering methodology, findings, and clinical implications."
2. "Review the summary above for accuracy, clarity, and completeness. Provide graded feedback."
3. "Improve the summary based on this feedback: [feedback from step 2]"

Each stage, the article says, adds refinement through focused instruction.